**My deploy script for self-hosted Claude Managed Agents on Docker Compose treats exit code 0 from the restart as "config applied." Good enough?**

No. The restart succeeds even if the server can't start, so a clean exit doesn't show that your new settings loaded. Add a health check as a second step.

After you edit the settings file, `compose.config.yaml`, run both commands from the directory that holds it:

```bash
docker compose restart cma-server
docker compose ps cma-server
```

The first command restarts the server so that it picks up the edited file. The second shows the state of the `cma-server` service, and your script should require that state to be `healthy` before it reports success.